The prefix `global.anthropic.` marks the one exception among Claude Mythos 5.2's model IDs. Four platforms accept the short form `claude-mythos-5-2`. The fifth needs the prefix placed in front, giving `global.anthropic.claude-mythos-5-2`, and that fifth platform is Amazon Bedrock (bedrock-runtime). A developer copying the short ID from a Claude API setup into a Bedrock setup has to switch to the prefixed form, and the organization must be verified in either case.